# Change proposal: let the migration agent finish on its own terms

**Problem.** Our code-migration agent runs `claude-opus-5-6` through many tool-use iterations on the Claude Messages API, and total token consumption grows significantly on large repositories. We want it to conclude gracefully at a budget that we choose.

**Proposal.** The agent already uses threshold compaction, the beta feature (`compact-2026-01-12`) that summarizes older context when input tokens hit a trigger. Setting `pause_after_compaction` makes the API stop after producing the summary block and return the `compaction` stop reason. Each pause gives our Python client a chance to increment a counter and estimate cumulative usage from it.

```python
TRIGGER_THRESHOLD = 100_000
TOTAL_TOKEN_BUDGET = 3_000_000
n_compactions = 0

response = client.beta.messages.create(
    betas=["compact-2026-01-12"],
    model="claude-opus-5-6",
    max_tokens=16000,
    messages=messages,
    context_management={
        "edits": [
            {
                "type": "compact_20260112",
                "trigger": {"type": "input_tokens", "value": TRIGGER_THRESHOLD},
                "pause_after_compaction": True,
            }
        ]
    },
)

if response.stop_reason == "compaction":
    n_compactions += 1
    messages.append({"role": "assistant", "content": response.content})
    if n_compactions * TRIGGER_THRESHOLD >= TOTAL_TOKEN_BUDGET:
        messages.append(
            {
                "role": "user",
                "content": "Please wrap up your current work and summarize the final state.",
            }
        )
```

Both settings sit in one `compact_20260112` edit. The counter and the budget live only in our code, and the wrap-up is an ordinary user message added once count times trigger meets or exceeds the budget.

**Risks.**

1. The figure is an estimate of tokens consumed, not an exact total.
2. The API pauses even when it writes no summary. The block's `content` is then `null` (`None` in Python), the API ignores the block, and nothing has been compacted. The code above keeps the original messages, as this case requires.
3. If safeguards block the summary, the stop reason is `refusal`, which this check misses. Looking for the `compaction` block catches every pause.